When a critical fix made during the Model Context Protocol (MCP) hard freeze, the final month before a specification release, is under embargo, its decision and validation record is not yet public. A restricted channel holds it for the embargo's duration, and publication comes once disclosure is allowed. Details of the fix that are sensitive for security reasons are handled under MCP's security disclosure process.